**Q: Am I right that, with no assessment data, the `k12-lesson-differentiation` skill supports below-level science students without handing them the explanation?**

Yes. For the default below-level profile, used when no formative assessment data is available, the science reference of Anthropic's `k12-lesson-differentiation` skill says: "Do not pre-scaffold the explanation content."

The primary scaffold is the sensemaking conflict frame, *"I thought ____ but I observed ____"*, chosen because the default student likely holds at least one common misconception. Scaffolding follows a set order: structured observation prompts come first, then misconception-surfacing sentence support, and then a CER (claim, evidence, reasoning) frame. Those supports give students a structure for their thinking, while the content of the explanation is left for them to supply.